**A 400 error from a document in an assistant turn (Claude API)**

After an upgrade from Claude API version `2023-06-01` to `2026-10-21`, a Messages API request that puts a document straight into an `assistant` message fails with status 400. The cause is a `document` block at the top level of that message's content, and moving the block to a `user` message is the fix. Sending back a web fetch tool result from Claude that contains a document does not trigger this error, because documents nested within another block remain valid.